**Why Claude's Microsoft 365 write tools may not be active**

When Claude can search Microsoft 365 but can't send email or Teams messages, two requirements are worth checking. Write tools have to be enabled for the Claude organization. The tenant's consent also has to include the extra Microsoft Graph scopes that support them, which is not the case if it was granted before write tools or the Teams write tools launched. The fix for older consent is re-consent: a Microsoft Entra Global Administrator approves the Microsoft 365 connector's updated permissions through the Enterprise Applications consent flow.